**We run Netskope at one site and a plain HTTPS proxy at another. Do we need a particular vendor to use Claude's Tenant Restrictions?**

No particular vendor is needed. Tenant Restrictions, which limit a corporate network to approved Claude organizations on Enterprise plans and in Console organizations, support these platforms:

- Cato Networks (Tenant Restriction policy)
- Cloudflare Zero Trust / Gateway (HTTP policy, add custom request headers)
- Island (header injection in Island Enterprise Browser, Island Extension, and Secure Web Gateway)
- Netskope (Header Insertion rules)
- Palo Alto Prisma Access (SaaS App Management)
- Zscaler ZIA (Cloud App Control policies)
- Generic HTTPS proxies with header injection capability

At the Netskope site, use Header Insertion rules. The plain proxy qualifies if it can inject headers. TLS inspection is required for the proxy rule.